**Q: My workspace is empty. I assumed the Managed Agents MCP server quickstart would set up an agent for me the first time I ran it. Is that how it works?**

It isn't. The `managed-agents/mcp-server-typescript` quickstart in Anthropic's claude-quickstarts repository creates no agents; it drives the Claude Managed Agents already in your workspace. You create and update agents with the `ant` CLI, the Console, or another quickstart's `./agents/setup.sh`. For an empty workspace, run that script in `../slack` or `../chat-sdk`.

The one resource the server does need is an environment, because `sessions.create` takes an `environment_id`. The quickstart defines that environment in `environment.yaml`.